The on-call engineer for a PHP parcel-tracking notifier plans to read response headers herself after each failed Claude call, so that she can decide whether to try again and how long to pause. She has started sketching a parser for that job.

The Anthropic PHP SDK already makes both decisions from the response. For the question of whether to retry, it looks for an `x-should-retry` header, whose value is `true` or `false`. When that header is present, the SDK obeys it and sets the HTTP status aside. A 503 marked `false` is therefore not retried, even though 5xx errors normally are.

The length of the pause comes from a second header, `retry-after`: the SDK waits as long as it says. With no such header, the SDK falls back to a short exponential backoff, meaning waits that grow from one attempt to the next.